Every new hire at a game studio follows a home-made checklist for linking Slack, Asana and Figma to Claude. The studio's admin wants to retire it and asks which tools can be authorized once for everyone.

Enterprise-managed auth, available on Claude's Team and Enterprise plans, provisions connector access centrally so members get it automatically at first login. The connectors that can currently be provisioned this way are Amplitude, Asana, Atlassian, Canva, Crossbeam, Datadog, Figma, Granola, Linear, Lovable, Monday.com, Notion, Slack, Supabase and Unblocked. All three of the studio's tools are included.

One caveat concerns the identity source. The beta Claude-issued option, which needs no identity provider, works only where the provider supports it, and its beta list has Figma but not Slack or Asana. Any MCP (Model Context Protocol) provider can add support for Enterprise-managed auth.